# Decision Guide: Which Form of `agent` to Pass When Creating a Session

Every session in Claude Managed Agents (beta) runs from a pre-created agent, which is a saved, versioned configuration. The `agent` parameter of `client.beta.sessions.create` (Python and TypeScript) accepts three forms.

**Should the session use the agent's newest configuration?** Pass the ID as a bare string, which resolves to the latest version.

```python
agent = "agent_abc123"
```

**Must the session run one specific version?** Pass a pinned reference, an object of type `agent` that holds both `id` and `version`.

```python
agent = {"type": "agent", "id": "agent_abc123", "version": 2}
```

**Does one session need different settings?** Choose `agent_with_overrides`. Beyond `id`, it takes the optional fields `version`, `model`, `system`, `tools`, `mcp_servers` and `skills`. The overrides affect that session only.

```python
agent = {
    "type": "agent_with_overrides",
    "id": "agent_abc123",
    "system": "Answer in short bullet points.",
}
```

Overriding `model` raises a follow-up question: which effort level should the session use? The `effort` saved on the agent is not carried into a `model` override. An override that includes `effort` sets the session's level, and one that omits it runs at the default effort level of the model it names. An agent saved with `high` effort therefore needs `"effort": "high"` repeated inside the override to be sure of keeping that level.

None of the three forms helps once the agent is archived. An archived agent is read-only, no new session can reference it, and the operation cannot be undone.